Picture a Claude Enterprise MCP tunnel that already has 100 routes when someone adds one more for an OAuth authorization server. The total is now 101, so the tunnel client of the tunnel stack can't connect, and all of its routes stop working, the earlier ones included. The configuration has passed the maximum for routes on a tunnel, which is 100 and counts OAuth authorization server routes too.